**A pause button that returns 400**

A food-truck ordering platform wants a "pause this key" button. The developer's first attempt switches off both places the key can be inserted. Her second attempt blanks the setting with a null. Each call fails with a 400.

Both failures are rules of `injection_location`, the object on a Claude Managed Agents (beta) `environment_variable` vault credential that says whether the secret is substituted into the `header`, the `body`, or both. At least one location has to remain enabled, so any create or update that would leave both disabled is rejected. An explicit `null` is rejected as well, whether it replaces the whole object or just one field, and the error says "omit the field instead".

When a field shouldn't be set, leave it out of the payload. To revoke access to the key, delete the credential or its vault.